**Declaring a Rust MCP server's identity and capabilities**

A Model Context Protocol (MCP) server states what it is called, which version it is, and which capabilities it offers, such as tools. In Rust with `rmcp`, as of the 2026-07-28 tutorial, those values are set on a `ServerConfig`: `server_info` takes an `Implementation` with name and version, and `capabilities` takes the output of `ServerCapabilities::builder()`. The config is returned from `get_info`, which the server's struct provides by implementing the `ServerHandler` trait:

```rust
#[tool_handler(router = self.tool_router)]
impl ServerHandler for Weather {
    fn get_info(&self) -> ServerConfig {
        let mut info = ServerConfig::default();
        info.server_info = Implementation::new("weather", "1.0.0");
        info.capabilities = ServerCapabilities::builder().enable_tools().build();
        info
    }
}
```